"A fast track that turns out to be wrong is worse than a thorough assessment on something low-risk." That reasoning makes the full AI impact assessment the choice whenever there is doubt, and also the default when the team's ai-governance-legal CLAUDE.md defines no fast-track criteria. In that second case Claude asks the user what criteria to record for future runs. The team's file otherwise decides which use cases get abbreviated treatment under the aia-generation skill in Anthropic's claude-for-legal repository.